**Trying to put the consultant on the team roster**

A travel-planning service has an agent that delegates to flight and hotel agents. Its developer wanted the guidance model on the same roster, so he created an agent called `anthropic.advisor` and listed it. The request came back with a 400 validation error.

In Claude Managed Agents (beta), the advisor is a model that the session's primary thread consults mid-turn, and it is configured only through the `advisor` setting of the `multiagent` block. It can't go in `subagents.predefined_agents` or `workflows.predefined_agents`, the lists of existing agents available for delegation and for workflow runs.

Enabling `advisor` also reserves the name `anthropic.advisor`. While it stays enabled, neither list may hold an agent with that literal name. He should drop the entry and keep `"advisor": {"type": "enabled", "model": "claude-opus-5-6"}`. Amazon Bedrock doesn't offer advisor models.